**I'm moving our uploads to asyncio with the Anthropic Python SDK. I figure I need to read each file asynchronously myself and pass in bytes. Right?**

That extra step isn't needed. The async client, `AsyncAnthropic`, uses the exact same file upload interface as the sync client. Give it a `PathLike` instance such as a `pathlib.Path`, and the file contents are read asynchronously for you:

```python
import asyncio
from pathlib import Path
from anthropic import AsyncAnthropic

client = AsyncAnthropic()


async def main() -> None:
    await client.files.upload(file=Path("/path/to/file"))


asyncio.run(main())
```

Since the interface is shared, the other accepted forms carry over too: a `(filename, content, content_type)` tuple or a `BinaryIO` file-like object.